**`egress-ca.key` and certificate renewal**

`egress-ca.key` is the private key of the egress gateway's certificate authority in self-hosted Claude Managed Agents on Kubernetes, deleted after installation. Renewal doesn't need it, because renewing creates the certificate authority and the gateway key again. While no session runs, repeat the whole install step that creates them, appending `--dry-run=client -o yaml | kubectl apply -f -` to each of its four `kubectl create` lines. Finish with:

```bash
kubectl -n cma-server rollout restart deployment -l anthropic.com/role=server
kubectl -n cma rollout restart deployment/cma-egress
```